Marisa, an events coordinator, is building a sponsor deck from logos in a folder that she connected to her task, and she wants Claude to stop asking at every save. Design and Slides in Claude Desktop on third-party (3P) offer **Allow for this task** on these approval prompts in 20.3155.0 or later.

In 20.10192.0 or later, choosing it for saves also covers files in connected folders, if Claude can read the file in that task without asking. In 20.12914.0 or later, choosing it for uploads covers those folders too, and both choices cover files that she attached to the task.

Some prompts remain. Claude still asks about a connected-folder file named like a file of passwords or keys, about attached files with some such names, such as `.env`, and while a hook could run when Claude reads a file.